**Which credential do I need to turn a `tkey_` ID into a readable name like `cost_code`?**

An Enterprise Admin API key with the `read:project_tags` scope. The `claude_chat_tags_updated` activity in the Compliance API's Activity Feed identifies changed tag keys only by IDs with the `tkey_` prefix. To read the key's text, get the tag key by its ID using that Admin key.

Plan for a second credential if you also want the tag's value. Values are in the `tags` object returned by List chats and Get chat messages, and those endpoints take a Compliance Access Key with `read:compliance_user_data`. Tags on chats are available to eligible Claude Enterprise organizations.